Working from a field office with a slow connection, Hamid logs every download as successful because the status was `200`. Later he finds that several saved files stop partway through.

On the Compliance API's Download Code Artifact Content endpoint, `GET /v1/compliance/apps/code/artifacts/{artifact_id}/content`, the `200` status is sent before the body finishes. An error after the download has started stops the body early, for example when a file stored compressed is too large once decompressed. A download that runs past a time limit stops the same way, so a large ZIP archive can end early on a slow connection like his.

For a single file with no `Content-MD5` checksum header, the only sign is a transfer that aborts before its last chunk. Hamid's script should detect that aborted transfer and record the download as failed, regardless of the status code.